**Why a tool call stops at a dialog tagged `input_required` in the MCP Inspector**

You call a tool on a modern (2026-07-28) MCP connection, and the Inspector's web client opens its pending-request modal with the tag `input_required`. The call is waiting for you, and it is sent again once you respond. Afterward the Protocol tab shows the several `tools/call` rounds inside a single conversation, for example Round 1 as `input_required` and Round 2 as `complete`, with other messages kept apart. This is the Inspector's manual, round-by-round handling of multi-round tool results (MRTR).